Over 140 million customers count on T-Mobile, according to the customer stories page that Anthropic publishes at claude.com/customers. The same page says that the world's top lawyers count on Harvey. In both cases it goes on to state that the company, in turn, counts on Claude. The phrase returns lower on the page as the heading "Count on Claude," which introduces "the teams who choose Claude for the work they have to get right."